**Six-minute builds and a script that gave up**

A release assistant for a mobile app lets Claude Opus 5.6 trigger builds from a script. Builds take six minutes. The developer sends each result back before the `expires_at` time on the paused response, yet the script has already stopped waiting.

This is programmatic tool calling: Claude's code runs in a code execution container (tool version `code_execution_20260120` or later) and waits for the application to answer a tool call. Claude's code stops waiting for a result after about 4 minutes. The `expires_at` timestamp falls after the call times out, so it is the wrong deadline, and a reply that beats it can still be late.

The remedy is to respond to each programmatic tool call as soon as possible and consider making the tool's execution faster. A six-minute build exceeds the limit, so the tool must be reworked to answer well inside about 4 minutes.